**Test `max` last**

`max`, a value of `output_config.effort`, belongs at the end of any effort comparison on Claude Sonnet 5.6. The model has five effort levels, and this one carries two risks. It can consume many more tokens without producing a better result. It can also reach the request's `max_tokens` output limit and return no text at all. Evaluate the other four levels before spending tokens on it.